**Q: New to Zoom Contact Center here. I want to send messages and also look back at past conversations, emails included. Which permissions cover that?**

Three OAuth scopes, which are the permission strings a Zoom app requests, are involved. The Zoom plugin for Claude, published in `anthropics/knowledge-work-plugins`, lists them in its granular scopes reference:

- Sending a message needs `contact_center:write:messaging:admin`.
- Listing message history needs `contact_center:read:messaging:admin`.
- Listing email message history or work item message history needs `contact_center:read:engagement_log:admin`.

Email history falls under a different resource from general message history: it uses `engagement_log` instead of `messaging`. An app that sends messages and reads both general and email history would therefore request all three scopes.